After a session is gone from a self-hosted Claude Managed Agents server, your database can still hold a record about it. If the session was checked for risky agent behavior before you deleted it, the outcome of that check remains stored, because deleting the session does not take it away. That remaining record is the session's risk detection review.